**Worked Example: Sorting Twenty Leftover Failures**

The counts below are illustrative. A team is tuning the reference content (the artifact) behind a Claude-powered coding helper, scoring each revision against a fixed eval. Progress has stopped, and they sort the 20 failures left in the train split, the cases whose transcripts they read while iterating.

**Six cases: artifact gap.** The transcripts show searching and guessing, and the needed facts appear nowhere in the artifact. These stay with the normal content loop, which is built for missing facts.

**Five cases: structural.** All five concern one programming language that has trailed the others whichever feature a round targeted, and the relevant material is in the artifact, unreached. The team splits its monolithic file and fixes the routing. They add no further text on the topic.

**Four cases: harness/infra.** Two timed out and one hit a rate limit before any scorable output existed. Those three leave the denominator until the harness is fixed. The fourth was recorded as a zero, but its transcript shows retries exhausted and an empty output, so it joins this bucket. The team agrees on how such scored-in zeros are treated before looking at score comparisons again.

**Five cases: variance.** These flip between pass and fail when the same code is run twice, and the flipping is as big as the recent round-over-round movement. That is the noise floor for the current lever. The team reports its best variant so far and weighs two options: more reps, meaning repeated runs per case, or a new target.

Fourteen of the 20 failures are not artifact gaps, so each cluster goes to its own fix.